**`sandbox_egress_restricted`**

`sandbox_egress_restricted` is an error code of Create Plugin Version, the Plugins API endpoint (`POST /v1/organizations/plugins/{plugin_id}/versions`) for uploading a new version of an organization-owned Plugin. It arrives with HTTP status 403, in the `error.details.error_code` field of the response body. The Plugins API is open to Claude Enterprise organizations only, which leaves out Claude Platform (Claude Console) organizations; organizations with HIPAA readiness enabled are also excluded.